**Q: Just deployed the sensitivity label list. How do I know it's working, and does everyone need to restart?**

In Claude Desktop 20.24353.0 or later, the local Microsoft 365 connector's list takes effect at the app's next check of the configuration, without a restart. Earlier versions apply it when Claude Desktop restarts.

To test, use one device and ask Claude to read a file that carries a listed label and a file that doesn't. Claude should fail on the first and read the second. Then open the connector's log, `mcp-server-office365-builtin.log`, in Claude Desktop's logs directory. Look for a line with `"event":"local_label_policy_loaded"`, where `"labelCount"` is the number of labels you listed.